**Searchable text versus identifier fields**

Marisol is building a help-desk assistant on Claude for a hardware vendor. Each piece of a manual has its text, a short explanation of where it fits in the whole document, and some ID values she needs for tracing results. She is unsure how to declare each field in Elasticsearch.

The Python code for Contextual BM25 (keyword search over a chunk plus its generated context) in the Claude Cookbook guide "Enhancing RAG with contextual retrieval" (September 13, 2024) treats the two groups differently. `content` and `contextualized_content` are searchable `text` fields with the `english` analyzer. The identifiers are set with `"index": False`: `doc_id` and `chunk_id` have type `keyword`, and `original_index` has type `integer`.

```python
mappings = {
    "properties": {
        "content": {"type": "text", "analyzer": "english"},
        "contextualized_content": {"type": "text", "analyzer": "english"},
        "doc_id": {"type": "keyword", "index": False},
        "chunk_id": {"type": "keyword", "index": False},
        "original_index": {"type": "integer", "index": False},
    }
}
```